**Getting trace IDs on Cowork events**

*Q: We run Cowork on a third-party deployment and want log events tied to spans in our observability backend. Possible?*

Yes, through the `otlpTracesEnabled` setting, which is in beta and applies to third-party deployments. It turns on OpenTelemetry trace export in addition to Cowork's events.

Once it's enabled, events emitted while a prompt is processed also carry `trace_id` and `span_id`. Those two values link each event to the session's trace spans, giving you end-to-end correlation in your backend. The `prompt.id` attribute, which ties together all events from one user prompt, remains the way to filter for everything a single prompt triggered.